**I reworded parts of my lesson by hand. If I ask for one change later, the k12-lesson-plan-creation skill regenerates everything and my edits are gone, yes?**

No, the skill's instructions say to keep them. For revisions, Anthropic's `k12-lesson-plan-creation` skill tells Claude to change the content file `lesson.json` first and then edit just that part of a Claude Doc. Doc text that reads differently from what Claude wrote is taken as a person's change and left alone, unless it is the part Claude was asked to change. On the Design canvas, which holds the printable pages as artboards, Claude is told to read each affected artboard, keep the teacher's edits, change only what was asked and never recreate the canvas.